Path, subdomain and non-default port are the URL parts that can break vault credential matching in Claude Managed Agents (beta). If a credential's `mcp_server_url` differs in any of them from the `url` declared for a Model Context Protocol (MCP) server, the two are not paired. With no matching credential in the attached vaults (registered collections of credentials), the connection is attempted unauthenticated. A server that requires authentication then causes a `session.error` event of type `mcp_authentication_failed_error`, while the session itself still starts.